An engineer at a solar-installation company pastes an email example at the bottom of the settings file for her self-hosted Claude Managed Agents server. She restarts, and the server never comes up. The example included a `console:` block, and the file already had one higher up.

That duplication is the cause. A self-hosted Claude Managed Agents server doesn't start if its settings file has two `console` sections. The only line she needed from the pasted block is `url`, the address that risk detection alert emails link to.

The fix is to delete the second `console:` heading and move this line into the section that was already there, indented alongside its other settings:

```yaml
  url: https://cma.example.com
```

A new `console` section is right only when the file has none yet. With a single section left, she restarts the server.